# Briefing: reviewing a Datadog SLO alongside events

**Scope.** This briefing covers the Datadog endpoints for service level objectives (SLOs) and events, as listed in the endpoint reference of the datadog-api skill in Anthropic's claude-tag-plugins repository.

**How an SLO is defined.** Its `type` is one of `metric`, `monitor` or `time_slice`. Thresholds are an array of objects giving a timeframe, a target and a warning level:

```
[{"timeframe":"30d","target":99.9,"warning":99.95}]
```

`POST /api/v1/slo` creates an SLO, and `PUT/DELETE /api/v1/slo/{id}` updates or deletes it.

**Measuring it.** Faceted search through `GET /api/v1/slo/search` takes `query`, `page[size]` and `page[number]`. Uptime over a window comes from `GET /api/v1/slo/{id}/history`, whose params are `from_ts` and `to_ts` in Unix seconds, `target` and `apply_correction`. The status corrections themselves are returned by `GET /api/v1/slo/{id}/corrections`.

**Finding events in the same window.** `GET /api/v1/events` queries the event stream. Its `start` and `end` are also Unix seconds, so the values used for SLO history can be reused. The remaining params are `priority`, `sources`, `tags` and `unaggregated`. In v2, events are searched with `POST /api/v2/events/search`, or with `GET /api/v2/events`, which runs the same search through `filter[query]`-style query params.

**Adding an event.** Posting to `POST /api/v1/events` requires only `DD-API-KEY`. The `date_happened` field is in Unix seconds, `priority` is `normal` or `low`, and `alert_type` is `info`, `warning`, `error` or `success`. The body also accepts `title`, `text`, `tags`, `aggregation_key` and `source_type_name`.